The example text in Section 5.4 Screen Failures of the NIH-FDA Phase 2/3 clinical trial protocol template addresses rescreening. Individuals who did not meet the trial's participation criteria because of a modifiable factor, which the protocol writer specifies, may be rescreened. It continues: "Rescreened participants should be assigned the same participant number as for the initial screening." Writers can customize this wording as needed. The template is included in the clinical-trial-protocol skill of Anthropic's anthropics/healthcare repository.